Working from Lisbon, Inês schedules a morning Slack summary for teammates in California. She writes only "9am", then starts to wonder whose nine o'clock Claude understood.

In Claude Tag, a scheduled job is a routine, and schedules run in UTC. When the message names no timezone, Claude uses the one on the sender's Slack profile, so her request followed her own profile's zone. To get the California morning, she names the timezone when setting the schedule:

```text
@Claude every weekday at 9am Pacific, post a summary of open threads in this channel and anything that looks like it's waiting on someone.
```

To confirm the time Claude set, she sends `@Claude !scheduled`. That list shows schedules in UTC, so the hour she sees will be the UTC equivalent of 9am Pacific. The UTC time stays fixed, so daylight saving changes shift the local time by an hour.